In the Claude Compliance API, `admin_api_key_created` is an activity type returned by `GET /v1/compliance/activities`, the endpoint that lists compliance activities for the authenticated tenant. Each activity of this type records that an admin API key was created. The `admin_api_key_id` field holds the tagged ID of the new key. An optional `scopes` field is an array of strings listing the scopes granted to that key, and it is empty for legacy non-scoped admin keys.

```
GET /v1/compliance/activities?activity_types[]=admin_api_key_created
```